Describing the desired behavior in an ordinary Claude chat is one way to get reusable instructions written. A user might ask that every dog description they request use only words starting with the letter A. Claude writes the instructions and might save them immediately. In cases where it is unable to do the saving, the fallback is to request a step-by-step guide from Claude. The folder of instructions that results is a skill.